# How to Roll Out Inference Hooks on a Claude Enterprise Plan

Inference hooks make Claude send each prompt to a server your organization hosts, which answers allow or deny before Claude generates a response. The steps below cover the choices to make when you introduce the feature on an Enterprise plan.

**1. Involve someone with the right role.** Owners and Primary Owners of the Enterprise organization are the people who can turn inference hooks on and manage them.

**2. Decide whether tool calls should be checked.** Turning on the "Validate tool calls" setting makes Claude send tool calls to your server as well, before those calls run.

**3. Choose what happens when your server fails.** Your server might be unreachable, return an error, or miss the time allowed for an answer. Left at the default, such a request goes ahead unchecked. If you want it stopped, go to "Failure handling" and set "Mode" to "Block the request."

**4. Decide on file checks.** On Enterprise plans, the same server can examine files that users upload to Claude before those files are stored. File checks start out off, so your server will not check uploads at this stage unless you enable them.

**5. Test in Claude Duet.** Hooks run in Claude Duet too. Try your policy there before you depend on it to block requests.

Steps 3 and 4 deserve a second look, because both defaults leave something unchecked: failed lookups let requests through, and upload-time file checks are disabled.